Every Monday, someone at a legal-intake startup opens the Claude Console and copies the company's throughput numbers into a spreadsheet by hand. A short Python script on Claude Platform's Rate Limits API, part of the Admin API, can replace that chore. The default client reads an Admin API key from `ANTHROPIC_API_KEY`; keys scoped to a single workspace don't work.

```python
import anthropic

client = anthropic.Anthropic()

for entry in client.organization.rate_limits.list():
    print(entry.group.type, entry.models)
    for limit in entry.limits:
        print(f"  {limit.type}: {limit.value}")
```

No paging logic is needed, because the loop fetches more pages automatically. Each entry is one rate limit group: `entry.group.type` gives its kind, `entry.models` names the models counted against it, and `entry.limits` holds limiters with a `type` and a `value`. The list covers the Messages API and its supporting resources, and excludes products such as Claude Managed Agents.